To connect Slack to Claude Managed Agents in Python, a bot needs one object that talks to Claude and another that receives Slack events. In the Claude Cookbook's data analyst bot, the first is `client = Anthropic()` from the Anthropic Python SDK. The second is `app = App(token=os.environ["SLACK_BOT_TOKEN"])` from `slack_bolt`, the package for Bolt for Python. Those two libraries, along with `python-dotenv`, `requests` and `markdown-to-mrkdwn`, come from this install line, which asks for `anthropic` 2.0.0 or newer:

```python
%pip install -q "anthropic>=2.0.0" python-dotenv slack_bolt requests markdown-to-mrkdwn
```